Advertisers who use Claude and run campaigns on Microsoft Advertising (Bing Ads) may need to audit an account, review search terms and negatives, or check the UET tag and conversion goals. They may also want to check a Google Ads import, build a Search campaign or recap results. The Claude marketplace lists one plugin that covers all six of these jobs, under the name Microsoft Ads Skills by PaidSync.ai.